The Members page of claude.ai organization settings offers owners of a Claude Enterprise organization an action named **Sign out everywhere**. When no Admin API key exists yet, it stands in for the API steps of the lost-device workflow: the email lookup and the beta request `POST /v1/organizations/users/{user_id}/sign_out`. Signing the person out of the identity provider, or disabling their account there, still comes first. An owner cannot apply the action to their own account. For their own sessions, owners go to their account settings in claude.ai and sign out from there.